**I'd assumed that when Claude works on my GitHub repo through Managed Agents, it falls under zero data retention and the transcript vanishes afterward. Correct?**

That assumption is wrong in the general case. Claude Managed Agents (beta), GitHub access included, is not eligible for zero data retention (ZDR). The one exception is self-hosted Managed Agents under Legacy ZDR. Transcripts don't disappear on their own either. A Managed Agents session is a stateful resource, and its transcript stays stored until you delete it. If you run a session against a mounted GitHub repository and don't want the transcript kept, deleting it is a step you have to take yourself.